**Seed versus refresh: the two baseline modes of owner-liveness-sweep**

In anthropics/claude-plugins-community, the `owner-liveness-sweep` action verifies the owners of external github.com marketplace entries against a baseline stored at `.github/owner-baseline.json`. Each key is an owner login in lowercase, and each login maps to the GitHub account id it resolved to when it was first recorded.

The account id is what makes the comparison meaningful. According to the action's README, GitHub account ids stay stable for the life of an account. A login that now resolves to another id has therefore been released and re-registered, and the sweep flags it as `identity_changed`.

Two modes maintain the file:

| | `seed` | `refresh` |
|---|---|---|
| Purpose | Initial adoption | Additive-only update |
| What it writes | A fresh baseline from live results | Adds live owners not yet baselined |
| Other effects | Owners that don't resolve are reported, never baselined | Prunes orphans, meaning owners whose entries have left the corpus |

`refresh` carries two restrictions. It never rewrites an id that is already recorded, so a login's first recorded id stays in place. It also refuses to run while any `identity_changed` finding is present; the affected entries must be reviewed to resolve those findings before the baseline can be refreshed. `seed` builds the file from whatever resolves live at adoption time and leaves non-resolving owners out of it.